Priya maintains a community college's course catalog on a modest server that slows down when automated visitors request many pages at once. Before deciding whether to admit AI crawlers, she wants to know how Anthropic's robots pace themselves.

Anthropic's principle is that its crawling should be neither intrusive nor disruptive. It aims for minimal disruption in two ways: being thoughtful about how quickly it crawls the same domains, and respecting Crawl-delay where appropriate. Crawl-delay is a non-standard extension to robots.txt, the file where a site sets rules for crawlers, and it serves to limit crawling activity.

Priya can therefore allow ClaudeBot, Anthropic's robot for collecting possible training content, while asking it to limit its activity:

```
User-agent: ClaudeBot
Crawl-delay: 1
```

Should a bot still seem to malfunction, she can email Anthropic from an address at the college's domain.